Updating the Claude SDK addresses older tool runners (beta) that can execute a tool call with half-finished input, a risk with structured outputs on Claude Opus 5.6 and Claude Sonnet 5.6. The update does not close every path. Current releases still run the incomplete call when code invokes `generate_tool_call_response()` or `generateToolResponse()`, or adds the turn through `pushMessages()` or `setMessagesParams()`. There is also a timing case involving complete calls, which can execute ahead of the stop; the option responsible is `run_tools_eagerly`, also spelled `runToolsEagerly`.